**A PreToolUse hook on the release tools**

A single PreToolUse hook, which Claude Code runs before a tool call, sits on the MCP `release` tools and sets autonomy per environment:

- **Dev:** `release`, `status`, and `rollback` are allowlisted; the hook allows `release`, and nobody approves.
- **Staging:** the same three tools are allowlisted; the hook asks the engineer, or allows `release` from the pipeline on main, where the approved merge counts as approval.
- **Production:** only `status` and `rollback` are allowlisted; `release` is denied unless the hook allows it, and the release manager approves through the change ticket.